**Review comments on a draft runbook for a Claude Enterprise MCP tunnel**

The draft describes a Helm deployment of an MCP tunnel in Claude Enterprise, in an organization that uses customer-managed encryption keys. Each quoted line needs a correction.

**"Our key encrypts all tunnel data."** It covers tunnel names and certificate authority (CA) certificates that were added while the key was active. Token names, certificate fingerprints and connector URLs are encrypted with Anthropic's key.

**"MCP requests and responses always use our key because they go through the tunnel."** Their key coverage is whatever applies to the Claude product sending them. Name that product in the runbook and state its coverage.

**"The tunnel client reports only its tunnel ID."** On connecting, it also sends route names such as `docs`, the tunnel client version and the proxy version. Since this deployment uses Helm, add the chart version to the list.

**"The tunnel secures our MCP servers, so they need no sign-in."** Three controls stay with the organization: requiring OAuth on each MCP server, keeping each server's tools to what its purpose needs, and restricting network access to the proxy and the servers. Assign someone to each.

**"Anthropic answers for the traffic in the tunnel."** The organization is responsible for all content and traffic that transits it. The runbook also lacks an escalation step, so add that the Anthropic account team gets notified when a compromise is suspected.

**"Audit CA fingerprints on running installs."** Stopped installs count too, as do installs sharing a cluster. Each Helm install is checked with its own name and cluster context.